# Questions and Answers for Security Leaders: Mend AppSec MCP

**Who is Mend AppSec MCP meant for?**
Its Claude marketplace listing describes a range of users that begins with an individual developer fixing an issue and extends to a security leader who manages an application security (AppSec) program. The product brings Mend.io intelligence into Claude.

**What can a security team ask Claude to do with its Mend.io data?**
Five kinds of request are named. A team can ask for a summary of critical findings, which are issues Mend.io has detected. It can have Claude identify overdue or blocked remediation work, meaning fixes that are late or stalled. Risk can be compared across applications or across teams. Claude can surface trends. Finally, it can generate executive-ready security updates from the team's data.

**What might such a request look like?**
A security leader preparing for an executive meeting could ask Claude to summarize critical findings, point out blocked remediation work, and then draft a security update from the organization's Mend.io data.

**Which outcomes does the product aim for?**
By the listing's account, Mend AppSec MCP helps teams prevent new risk, resolve existing findings faster, prioritize what matters, and demonstrate measurable security progress. It is said to do this by placing the right Mend context in the workflow where decisions are made.

**Does it include tools for custom SAST protocols?**
Yes. SAST is static application security testing, and five of the listed tools carry the custom SAST protocol name: `mend-custom-sast-protocol-guide`, `mend-custom-sast-protocol-validate`, `mend-custom-sast-protocol-upload`, `mend-custom-sast-protocol-download` and `mend-custom-sast-protocol-approve`.